A calendar server might expose `delete_all_events` and `share_calendar_publicly` alongside tools that an application does want. With the beta MCP connector in the Claude Messages API, those two can be disabled while the rest of the Model Context Protocol (MCP) server's tools stay on. Add this to the server's `mcp_toolset`:

```json
"configs": {
  "delete_all_events": { "enabled": false },
  "share_calendar_publicly": { "enabled": false }
}
```

The pattern is called a denylist. Applying it to write or destructive tools is the recommended approach when the assistant should be read-only or when a human should confirm before state changes.